# The software stack behind Binder Gauntlet

Binder Gauntlet, a Claude Code skill from Anthropic's `anthropics/life-sciences` repository, drives open-source tools to design and check de novo miniprotein binders. Its guide sorts the required software into four groups.

**Backbone generators.** At least two are required, chosen from RFdiffusion or a successor (RFdiffusion3, RFD4-Proteina), BindCraft, PXDesign, BoltzGen, Proteina-Complexa, and the ESM cookbook's gradient-guided binder design through ESMFold2. A group may also use another open de novo binder generator that it trusts.

**Sequence design.** This step uses ProteinMPNN or SolubleMPNN (the LigandMPNN code base).

**Structure prediction for screening.** Again the minimum is two, from AlphaFold2-multimer (ColabFold), Boltz-2, Chai-1, ESMFold2 and Protenix. The workflow has Claude use two of these predictors during design. The guide adds that one or two more are ideally held back for the final check.

**Analysis.** The analysis group contains TM-align or US-align, DockQ, DSSP, freesasa or another solvent-accessibility library, Biopython, and an ipSAE script. ipSAE is the interface predicted-aligned-error score of Dunbrack, 2025.

All of this software is installed before the Claude Code session begins. When the tools run on a single GPU machine (the guide's Route A), they are installed on that machine. When GPU steps run as batch jobs on a cluster (Route B), they go into the container image that the jobs use. In either case the guide says to install each tool from its own repository and to check its licence against the organisation's policy.